A video with no speech still contains scenes, actions and on-screen text, and these can be analyzed one shot at a time through Claude. Summaries and answers come with playable clips that show the moments they draw on. The Claude marketplace listing for the VideoDB connector claims both abilities under its heading "Watch and understand videos."